Skill lifecycle management for Agent Skills in an enterprise runs through six steps: plan, create and review, test, deploy, monitor, and iterate or deprecate. The plan step comes first. In it, the organization identifies workflows that are repetitive, that are error-prone, or that require specialized knowledge. It then maps those workflows to organizational roles and determines which of them are candidates to become Skills for Claude.